Two skills performing identical arithmetic must not end up with two different multiples of one limit. To prevent that between `ncr-writeup` and `root-cause-capa`, each measurement, control limit, ratio and count stated in the chain is printed directly from its computation and listed beside it, and the written text quotes those numbers. This mandatory listing sits inside the evidence appendix and is called the figures block in Claude for Manufacturing's `inspection-to-capa` skill.